**Infringement tests and timing in the ip-legal cease-desist skill**

The cease-desist skill in Anthropic's ip-legal plugin says that trademark likelihood of confusion turns on multi-factor tests, naming Polaroid, AMF and Sleekcraft, and that the test depends on the circuit. The forum's test is therefore marked `[SME VERIFY]`, the skill's tag for points needing expert verification. For copyright, the skill looks to access plus substantial similarity. It also tells Claude to flag date issues on the face of an incoming cease-and-desist letter: laches, statute of limitations, and registration timing for US copyright statutory damages.